**Finding out that a managed settings file is not applied**

A managed settings source such as `managed-settings.json` can exist and still not be applied, which happens when a managed source with higher precedence is active. Claude Code reports such cases in `/status`. The sources passed over for this reason are listed on the `Skipped sources` line, which came with Claude Code 2.1.243.